**The only Sonnet advisor that a Sonnet 5.6 executor takes**

Among the Sonnet models, a single one may guide a Claude Sonnet 5.6 executor (the request's `model`) through the Claude API advisor tool, which is in beta. The same advisor also serves Claude Sonnet 5.5, Sonnet 5 and Sonnet 4.6, Claude Haiku 5.5 and Haiku 4.5, and Claude Opus 4.8, 4.7 and 4.6. Its range ends there: Claude Opus 5, Opus 5.5, Opus 5.6 and all Fable and Mythos executors treat it as an invalid pairing. The ID to put in the advisor tool's `model` field is `claude-sonnet-5-6`.